A craft brewery's developer is building a keg-tracking assistant on the Claude API. She uploads a folder of instructions and scripts for it through the Claude Console, then keeps refreshing the page, expecting a security verdict before she ships.

No verdict will arrive. Her folder is a custom Agent Skill, and Skill content scanning doesn't cover the Claude API. Skills uploaded through the Skills API (`/v1/skills`) aren't scanned, and uploads made from the Claude Console fall under that same rule. The automated scan is a Claude Enterprise option for claude.ai and Claude Cowork.

For an API deployment like hers, the safeguards to rely on are the manual Skill review checklist and version pinning. The checklist includes reading every file, running scripts in a sandboxed environment, and checking for credentials, network calls and adversarial instructions.